"AI in clinical development must be safe, explainable, and accountable" is the principle that one partner of Anthropic says the two companies share, and it gives that alignment as the reason the partnership works. The same partner predicted a 2030 clinical trial that AI designs, intelligent agents manage, and continuous optimization improves in ways beyond human bandwidth at scale. The prediction and the principle both appear on Anthropic's life sciences page in a testimonial from Evinova.